# Design note: locating a fault along the route from Claude Desktop on 3P to an LLM gateway

Requests from Claude Desktop on third-party (3P) can cross several components before an LLM gateway handles them. Several error messages indicate which component is at fault.

**The certificate chain.** `Unable to connect to API (INVALID_PURPOSE)` points to a certificate in the gateway's chain that isn't valid for its purpose. Either a certificate's extended key usage omits server authentication, or a root or intermediate certificate lacks the marking of a certificate authority.

**Proxies and load balancers.** Compaction shortens a conversation through a summary request. When it fails, the evidence is the response, in the gateway's logs, to the last `POST /v1/messages` request that the session sent before the failure. A timeout, `504`, or `524` there shows that a proxy or load balancer on the route closed the summary response before it finished.

**The gateway or something in front of it.** Certain streaming failures, for example a stream that stops partway, cause Claude Code to send the summary request again with the `stream` field set to `false`. The message `API returned an empty or malformed response` describes the answer to that non-streaming request. Its status signaled success, but its body wasn't a Messages API response. It may have been empty, an HTML page, a stream of server-sent events, or JSON in another format.

The gateway's logs separate the two suspects:

- If the non-streaming request is logged, inspect what the gateway returned for it.
- If it is absent, a component in front of the gateway answered, such as a proxy, a firewall, or a sign-in page.